**Stopping Claude from reporting alerts the team ignores**

When a team already regards certain alerts as false alarms, it can keep them out of the monitor checks that Claude runs in Slack. The fix in Claude Tag is to write those alerts down where Claude will take them into account and skip them: open the channel's **Configure** page and list them in the field named **Channel instructions**.